**Side by side: the two billing routes in Linked billing**

Whichever way a request is billed in Linked billing (a Claude Platform beta in which customers fund your product's Claude usage from their own Claude organization), it counts as your OAuth app's operator service account. The routes differ in the credential the request carries.

| | Operator's own credential | Customer's OAuth access token |
| --- | --- | --- |
| How the customer is determined | The request names the customer's user profile | The token can bill only its own customer |
| When it fits | Your back end bills only this way | Code you don't fully control calls Claude for a customer, such as an agent in a sandbox, or you want each billed request to use the customer's token |
| **Offline access** setting | Leave off if this is your only route | Turn on |

**Token lifetime.** Every connection, meaning the link to one customer's organization, yields an access token for that customer. It expires within 1 hour. A refresh token obtains new access tokens without sending the customer another prompt, which is why the token route calls for **Offline access** on the app's **Permissions** tab in the Claude Console.

**Where token requests run.** Calls made with a customer's access token execute in a single workspace of your organization, known as the app's default workspace and stored as `connection_token_workspace_id`.

One requirement does not vary by column. A new app needs a default workspace even when it bills purely with the operator's credential and never sends a request with a customer's token.